A call-center operator's weekly digest crashes while splitting an address at the `@` sign. The offending record belongs to someone who left last month:

```json
{
  "workspace_id": null,
  "user": {
    "id": "user_01HqRsTuVwXyZaBcDeFgHiJk",
    "email_address": null
  }
}
```

These fields come from a local session, a conversation run on a user's machine, returned by the Compliance API for Claude Enterprise. `user.email_address` is `null` in two cases: the account has been deleted, or the user is no longer a member of an organization the key can read. `workspace_id` is `null` when the session was not associated with a workspace, so the digest's per-workspace grouping needs a fallback as well.

`user.id` is always set and survives account deletion. The digest should key people by `user.id`, use the email only as an optional label, and check both nullable fields before using them.